When a Python Agent SDK run ends with an `error_*` subtype such as `"error_max_turns"`, its `ResultMessage` carries no final assistant text and no HTTP status. Both belong to `subtype="success"` alone: the text sits in `result`, and the status code of a terminating API error sits in `api_error_status`, which is `None` if no such error occurred. For the error subtypes, the loop-level strings, including the max-turns message, are found in the `errors` list.

```python
def details(message):  # message is a ResultMessage
    if message.subtype == "success":
        return message.result, message.api_error_status
    return message.errors
```